The social-content-engine skill's worked example, in Anthropic's small-business plugin, closes by naming what its second run shows. Three weeks after building a calendar for the fictional HVAC company Okonkwo Mechanical, the skill opens that standing calendar, reports what is published, what is queued and when the gap starts, and offers to extend it. The example's last line describes this behavior: "That is the difference between a campaign generator and a content operation."